**Q: I thought skill scanning in Claude Enterprise was opt-in. We never touched the setting, so it's off for us, right?**

It's likely on. **Skill and plugin security scanning**, which checks third-party skills and plugins that users upload or edit for malicious content, is on by default, where available, for Claude Enterprise organizations that haven't set it. Organizations that already turned it on or off keep their choice, so the default doesn't override an earlier decision. "Where available" matters: scanning isn't offered to organizations using customer-managed encryption keys (CMEK), zero data retention (ZDR), or HIPAA configurations. You can confirm your setting on the "Policy" tab in Organization settings > Plugins & skills.